The difference between `"agent_01..."` and `agent_01...` is a pair of quote characters, and the next shell command needs the version without them. After `--transform id` has narrowed a Claude API response to one string, the Anthropic CLI (`ant`) can print that string unquoted, in the manner of jq. The flag for it is `-r`, or `--raw-output` in full.

```sh
AGENT_ID=$(ant beta:agents create --name "Docs Agent" --model '{id: claude-sonnet-5-6}' \
  --transform id --raw-output)
ant beta:agents retrieve --agent-id "$AGENT_ID" --format json
```